IP allowlisting became available to organizations in the Claude Console on November 5, 2026, in beta. Once an organization set up its list, requests to covered services from any address missing from the list were refused. The effect was to limit where a leaked API key can be used. Entries could be IPv4 addresses, IPv6 addresses or CIDR ranges, with a maximum of 1,000 per organization.